**Q: We just set up our Claude Desktop deployment configuration for the first time, and the compliance event lists a pile of "changed" settings. Nothing existed before, so is this a bug?**

That is the expected behavior. On the configuration's first version, the `claude_desktop_deployment_configuration_updated` activity in the Compliance API feed (`GET /v1/compliance/activities`) fills `identity_settings_changed` with every provider, project, account, tenant or client setting that the configuration states, and `local_execution_settings_changed` with every local-execution setting that it states. You can recognize this record by its `version` field, which starts at 1. For later updates, the two arrays list the settings whose value that update added, changed or removed. In every version they hold setting paths and never values.